**Set `autoUpdatesChannel` to stable, but my Homebrew install of Claude Code doesn't seem to care. Why?**

Homebrew installations don't use that setting to pick a release channel. The cask you installed decides it: `claude-code` follows the stable channel, while `claude-code@latest` follows the latest channel. So for stable releases through Homebrew, the `claude-code` cask is the one you want.

Linux package managers behave in a similar way. When Claude Code comes from the apt, dnf or apk repositories, the channel is determined by which repository you use, and `autoUpdatesChannel` isn't what selects it.